Gradial, an AI-native marketing execution platform, built its architecture and agent harness as multi-model from the time it launched. An orchestration engine routes each task to the model that best fits that customer's context. According to Anthropic's case study, Gradial's biggest challenge was orchestrating tasks in which a model had to do three things simultaneously: follow conditional instructions precisely, maintain governance across long workflows, and author content within complex design systems.